To hold a Claude Code plugin marketplace at one branch or tag, append that branch or tag to the repository address when adding it. For GitHub the address is `owner/repo`, so `/plugin marketplace add your-org/plugins#v1.2.0` pins the `v1.2.0` tag. For a repository on any git host the address is the full clone URL, as in `/plugin marketplace add https://gitlab.example.com/your-group/your-marketplace.git#v1.0.0`. The appended part is the optional `#ref` suffix.